A plugin author suspects that Claude Code isn't sending the instructions and tools she expects, and she has resorted to asking Claude to repeat back what it received. She would rather inspect the outgoing request itself.

Claude Code can log it through OpenTelemetry. The event `claude_code.api_request_body`, with `event.name` set to `"api_request_body"`, is logged for API request attempts when the `OTEL_LOG_RAW_API_BODIES` environment variable is set. A value of `1` selects inline mode, which places the body in the event. A value of `file:<dir>` selects file mode, where the event points to a file in that directory.

```bash
export CLAUDE_CODE_ENABLE_TELEMETRY=1
export OTEL_LOGS_EXPORTER=console
export OTEL_LOG_RAW_API_BODIES=1
claude
```

The event includes `model`, taken from the request parameters, and `query_source`, the subsystem that issued the request (for example `"compact"`). She uses `query_source` to find the attempts she cares about.